**Who can manage an organization's Claude plugins**

To let someone other than an Owner or Primary Owner look after plugins, a Claude organization on an Enterprise plan can give that member a custom role that covers managing the organization's libraries. On a Team plan, the people who manage organization plugins are Owners and Primary Owners. Whoever does the work should first confirm that Skills and Cowork are both switched on for the organization, since plugin marketplaces depend on the two together. The controls themselves live in Organization settings > Plugins & skills.